Conversations in a code review bot grow with each comment thread, and its author wrote bookkeeping logic to remember exactly where earlier requests had marked content for reuse. The same bot also re-reviews old pull requests in overnight bulk jobs.

Both parts rely on prompt caching, the Claude API feature that caches and reuses prompt content, and both were touched by updates in January 2025. On January 15, 2025, prompt caching became easier to use: when a request sets a cache breakpoint, the marker for content to cache, the API automatically reads from the longest previously cached prefix. Finding the best earlier match became the API's job. Five days before, on January 10, 2025, Anthropic had optimized prompt caching support in the Message Batches API, which processes large batches of messages asynchronously, to improve the cache hit rate for jobs like the overnight reviews.